**Q: When my MCP tool's response goes over the size cap, I was planning to chop the string at the limit and add an ellipsis. That's the normal approach, isn't it?**

Not in the mcp-builder skill's SDK v2 guide (anthropics/skills repository), which rules it out. To stay under `CHARACTER_LIMIT`, the cap on a response's length, the guide says to return **fewer items** and never to cut text.

Two things stay correct when you drop whole items. First, `next_offset`, the field that says where the next page starts, points at the first item that was left out. Second, in JSON mode the text still matches `structuredContent`, since both are built from the same shorter list.